Discord bot tokens, as the `/discord:configure` skill in Claude Code's Discord plugin describes them, are "long base64-ish strings" that typically start with `MT` or `Nz`. A token is generated in the Discord Developer Portal under Bot → Reset Token, and it is shown only once. The skill saves it when the token is passed as the argument:

```
/discord:configure <token>
```